**Need Claude's research briefs to be traceable. Simplest approach?**

Have Claude cite quotes and sources for each claim it makes. That makes the response auditable: a reviewer can take any statement in the brief, see which passage and which source it rests on, and compare the two.

```text
Write a brief on the findings in these reports. For each claim, cite the source and a direct quote that supports it.
```

Verifying with citations is one of the basic strategies against hallucination, the term for output that is factually incorrect or inconsistent with the given context. Apply the requirement to every claim so that nothing in the brief goes untraced. Citations reduce hallucinations without eliminating them, and critical points deserve a check against the originals, especially ahead of a high-stakes decision.